**Design note: a log record for Claude API refusals**

A team calling `claude-opus-5-6` through the Messages API wants one log row per response, so that refusals can be counted and grouped later. A refusal is a response with `stop_reason: "refusal"`, and its particulars are in the `stop_details` object. Four decisions shape the row.

*Which column marks a refusal.* The team stores `stop_reason` and filters on it. Treating a non-null `stop_details` as the marker looks tempting, since that object is normally `null` for all other stop reasons. It stops working once Resumable Messages is turned on: from then on each response carries `stop_details`, with a `type` that repeats `stop_reason`.

*How to type the category.* `category` becomes a nullable free-text column rather than a closed enum, because code has to accept values it doesn't recognize. A refusal that matches no named category has `null` in both `category` and `explanation`. That `null` is final, so no job should try to backfill it. `explanation` is stored verbatim for people to read, and no report parses it.

*Which columns are optional.* `recommended_model` exists only when the request set `fallbacks`. It is logged as a hint, since the request might not be valid for the model it names. `fallback_credit_token` and `fallback_has_prefill_claim` show up with one of the fallback credit betas.

*Where streamed values come from.* For streams, the logger reads both fields from the `delta` of the `message_delta` event. This Python function takes that event as parsed JSON:

```python
def log_row(message_delta_event):
    delta = message_delta_event["delta"]
    details = delta.get("stop_details") or {}
    return {
        "stop_reason": delta["stop_reason"],
        "category": details.get("category"),
        "explanation": details.get("explanation"),
        "recommended_model": details.get("recommended_model"),
    }
```